A finance manager at a furniture retailer already keeps the company's sales records in a MotherDuck data warehouse, and she already uses Claude for other work. What she lacks is a link between the two, so that the assistant she talks to can reach the numbers she is asking about.

The Claude marketplace has a listing for this purpose. It is named MotherDuck and carries the tagline "Get answers from your data". The integration connects AI assistants to a user's MotherDuck data warehouse, which is the connection she is missing. To set it up, she opens the listing at https://claude.com/marketplace/plugins/motherduck and selects "Add to Claude", a link that opens in a new tab.